**Cutting sessions off from metadata without cutting off the machine**

Other accounts on a runner's VM can keep reaching the cloud metadata server while sessions lose access to it. For self-hosted Claude Code runners using the self-hosted Agent Proxy (public beta), scope the block to the sessions' account or pod, and expect metadata-served credentials to no longer reach sessions afterward. Kubernetes deployments rely on a control from their cloud. On a VM, metadata addresses on both IPv4 and IPv6 are already refused for the runner's user by the outbound rule known as the runner egress rule.